Two routes lead to a permitted tool call in Claude Managed Agents. On one, the tool's resolved policy is `always_allow`, and the event shows `evaluation: {"type": "always_allow"}`. On the other, the server judged this particular call safe under the `auto` policy, and the event shows `evaluation: {"type": "auto", "evaluated_permission": {"type": "allow"}}`. Both routes set the top-level `evaluated_permission` to `"allow"` and mean the call has executed. Custom tools differ: an `agent.custom_tool_use` event marked `"allow"` is still waiting for your application to run the tool.